A 403 `permission_error` comes back from the Claude API when the `anthropic-workspace-id` header names a workspace in which the API key's owner holds a role that doesn't allow the request. The message is something like `The account linked to this API key does not have permission for this endpoint.` Workspace User and Workspace Billing are two roles that trigger it on Messages requests, since neither can send them.